**How would Claude actually fit into a class under Jeff Rubin's plan at Syracuse? Does it replace the lecture?**

No, the lecture stays. Jeff Rubin, Syracuse University's Chief Digital Officer, described a model he is trying to build in which professors lecture and then put out a case study challenge based on the material. As students respond, Claude assesses where each one stands and gives tailored feedback. All of that flows into learning analytics, so the professor gets a real picture of where students are. Rubin noted that the picture changes with every class, since a student might struggle with one topic and excel at the next. He presented this as something he is working toward.